**Picking up where a paused response left off**

Fatima's translation pipeline asked Claude for a long manual, and the response paused at its length limit and returned a token. She doesn't want to start the whole job again, and she needs to know where that token goes.

In the beta Messages API, a request sent with `resumption` enabled pauses the turn at a limit, and `stop_details.resumption` in the response says whether a token continues it. To continue, Fatima sends a request with `resumption` still enabled and puts that token in its `token` field:

```json
{
  "resumption": {
    "type": "enabled",
    "token": "<token from stop_details.resumption>"
  }
}
```

The token must come from the response that the new request continues. Refusals are a special case that her code should handle separately: after a refusal, the token is for another model.